**Declaring a custom tool's inputs explicitly**

Some Python tool code passes its input definition as an explicit `input_schema` argument, for example `{"latitude": float}`, and does not rely on pydantic `Field` annotations in the function signature. That style belongs to the `@tool` decorator, which the Claude Agent SDK provides for custom tools. The signature-based style with `Field` belongs to a different decorator, `@mcp.tool` from the MCP Python SDK.